**`auto` policy: `allow` and `ask` judgements**

`auto` is the permission policy under which the Claude Managed Agents (beta) server judges each tool invocation individually. The tool use event's `evaluation` object then has a nested `evaluated_permission` that holds the judgement. Type `allow` means the invocation was judged safe to execute without client approval. Type `ask` means no judgement was reached and the invocation is held for client approval; its `reason_code` is currently "indeterminate".

```json
{
  "evaluation": {
    "type": "auto",
    "evaluated_permission": {"type": "ask", "reason_code": "indeterminate"}
  }
}
```